**I want Claude Academy enrollments oldest first, in big pages. Which query parameters?**

Set `order` and `limit` on the Admin API request:

```
GET /v1/organizations/academy/enrollments?order=asc&limit=1000
```

`order=asc` reverses the default of `desc`. `limit`, the number of enrollments that a page holds, accepts 1 to 1,000, so this request asks for the largest page. Sorting uses `created_at`, the time the member first enrolled, unless you pass `order_by=updated_at`, the only other sort field. All of the parameters are optional: a request with none of them returns 20 enrollments per page, sorted by `created_at` in descending order.